# Worked example: asking Claude for a proposal with claude-docs in place

Suppose an engineer's workspace uses `claude-docs`, the plugin from Anthropic's `anthropics/claude-tag-plugins` repository on GitHub that links Claude with Claude Docs. The engineer writes to Claude: "Draft a proposal for my team on changing our release schedule."

1. **The request is for a document that other people will read.** The engineer's teammates are the audience, and a proposal is one of the examples that the plugin's README names, alongside a spec and a write-up of a plan.
2. **The request goes to Claude Docs.** That is the destination that `claude-docs` sets for a document meant for other people.
3. **Claude replies with a link.** Once the doc is drafted, the engineer receives the doc's link from Claude.

Had the engineer asked for a spec for colleagues, or for a plan to be written up for them, the same sequence would apply. The README describes the behavior in one sentence: "A request for a document meant for other people, such as a spec, a proposal, or a write-up of a plan, then goes to Claude Docs, and Claude gives you the doc's link when it's drafted."

Other plugins in `anthropics/claude-tag-plugins` also deal with written content, each through its own service, because the repository gives every service a separate plugin. The `confluence` plugin covers searching pages, reading, creating and updating content, spaces and comments. The `google-drive` plugin covers searching, reading, uploading and sharing files, along with folders and Docs/Sheets export. Connecting Claude to Claude Docs is the role of `claude-docs`.